**Looking up an Enterprise Frontier Safeguards feature for a customer**

Customer-managed encryption keys (`cmek`), customer-owned storage (`storage`) and using models that normally require data retention with no data retained (`data_retention_exemption`) are the Enterprise Frontier Safeguards features that a Claude API user profile (beta) reports. A key's presence shows that the caller's organization may read the feature, not that it is approved, and a key's absence is no evidence of inactivity. Unknown keys can be skipped, since Anthropic may introduce more features. The map is `programs.efs.features`, unavailable under `user-profiles-2026-09-04` and earlier beta headers, which omit `programs`.